What a user receives at the end of international expansion planning in Anthropic's claude-for-legal employment-legal plugin is a markdown document titled "International Expansion: [Country] — [Date]". It lists the first hire target, the 12-month headcount, the roles and the path of the tracker file. After that come "EOR vs. Entity" (employer of record versus a local entity), "Who needs to be looped in — and what to ask them", and an open items table:

```markdown
| # | Item | Owner | Status |
|---|---|---|---|
| 1 | [item] | [owner] | Open |
```

This plan is the output of Step 6 of the international-expansion skill.